A moving company's quote-drafting assistant is evaluated on 40 cases, three repetitions each. The background job announces that it has ended, and the developer starts typing the new score into the team channel.

One check comes first. In `/claude-api hillclimb`, the loop in which Claude improves an app against a fixed eval, the completion notification from a background `Bash` run says only that the runner exited. It does not establish that the results are complete. The confirmation is on disk, in the round's `vN/` directory. `vN/results.jsonl` should hold N×R rows, cases times repetitions, which is 120 here, and `vN/summary.json` should exist. If rows are missing, the fix is to re-launch the same command, which resumes where it stopped because resume is idempotent at (case, rep).